A bookkeeper's son set up an agent that corrects one spreadsheet stored in S3, and he wonders where the corrected version should go so that it lasts. His session runs on Claude Managed Agents on Amazon Bedrock (beta API), which offers two S3 resource types with different timing. An `s3_object` resource copies one object into the sandbox when the sandbox first starts, and copies it again at a later start only if the copy is gone. An `s3_mount` resource mounts a whole S3 folder, and does so every time the sandbox starts.

The spreadsheet arrives as a copy, so to keep the changed file he has the agent save it in an `s3_mount` folder whose `mount_as` is `read_write`. Both entries go in `resources` of `POST /anthropic/v1/sessions`, and both need S3 folders and files turned on for the account.